**Confirmation before a fault is injected**

Before a fault is injected through a chaos experiment, Claude asks the user, according to the Claude marketplace listing for the Steadybit connector. The listing traces this to the way the tools are flagged. The step that starts an experiment carries a destructive marking, while tools that only read data from the user's Steadybit tenant carry a read-only annotation.